**How `configs` entries work in `agent_toolset_20260401`**

The `configs` array of `agent_toolset_20260401`, the Claude Managed Agents toolset, holds settings for individual tools. Each entry is identified by its `name` and typed by an optional `type`. Requests that pass only `name`, `enabled`, and `permission_policy` continue to work. In the typed SDKs, the entries became per-tool types with the August 19, 2026 update. An entry without `type` looks like this:

```json
{"name": "web_search", "enabled": true}
```